Logging how many tokens came from Claude's prompt cache needs just one lookup on the response. Developers using the Claude SDK for TypeScript, Python, Rust or Ruby share the same access path: go to the response's `usage` object and read the snake_case field, written `response.usage.cache_read_input_tokens`. Other SDK languages (Go, C#, Java, PHP) use different casing. A TypeScript example:

```typescript
console.log(response.usage.cache_read_input_tokens);
```